Hosts connected to many MCP servers, or to servers with many skills, gain the most from avoiding an extra request for each skill. The Model Context Protocol Skills Extension (SEP-2640, created 2026-04-23) removes that extra request by making each listed entry a full manifest, with verbatim frontmatter and file digests. Registry building, presenting a skill for approval, tying the approval to content and checking each file read afterward can all rely on data already received. That data comes from a single run through the pages of `skills/list`.